**401 Unauthorized from an MCP server**

401 Unauthorized is one of the common authentication issues listed in plugin-dev's reference on authenticating Model Context Protocol (MCP) servers in Claude Code plugins. The reference gives four checks for it. Confirm that the token is set correctly, verify that it hasn't expired, check that it has the required permissions, and make sure that the header format is correct.